If every request carries all the information a server needs to process it, requests have no dependencies on one another. A horizontally scaled, load-balanced Model Context Protocol (MCP) service can then ask the client for input in the middle of a tool call with no persistent storage layer, no stateful load balancing and no SSE stream. Lowering cost this way for ephemeral tools, those that accumulate no state on the server, is the stated goal of proposal SEP-2322, Multi Round-Trip Requests, created 2026-02-03.